**An exported spreadsheet as a supply-chain attack**

If a user opens a file in Excel and it sets off a macro or sends data out through DDE, the file has become a supply-chain attack on that user. Anthropic's claude-for-legal entity-compliance skill gives this as its reason for refusing to treat cell sanitizing as a matter of choice when Claude writes Excel, Sheets or CSV output. The safeguard, which the skill labels "not optional", is its formula injection defense.